Every test passed on Diego's laptop, yet once his newsroom's editors began using his HTTP MCP server at the same time, some calls came back with `-32603` "Internal server error". His `createServer()` factory, the function that supplies the `McpServer`, returned one object created at module scope.

In v2 of the MCP TypeScript SDK, the factory must return a new `McpServer` on every call. The mcp-builder skill's Node/TypeScript v2 guide explains why the mistake hides: manual tests and the self-check script send one request at a time, so a shared instance passes them. A request that arrives while another is being served fails with that error, and the cause goes only to the handler's `onerror` option. Diego's fix is to construct the server inside the factory:

```typescript
function createServer(): McpServer {
  const server = new McpServer({ name: "example-mcp-server", version: "1.0.0" });
  // register tools on this new instance
  return server;
}
```